An open-source spending widget has a bug report: "Works for my friend's company, not for mine." The widget calls `/v1/organizations/cost_report`, the friend has a Claude Console organization, and the reporter's employer runs Claude Enterprise on claude.ai.

The cause is that Anthropic's two legacy usage and cost APIs are each tied to a single product. The Usage and Cost API, home of that endpoint, serves Claude Console (Claude Platform) organizations and takes an Admin API key or another Admin API credential. Claude Enterprise organizations can't call it. Their legacy counterpart is the set of cost and usage endpoints in the Claude Enterprise Analytics API, which take an Analytics API key and aren't available to Claude Console organizations. To support both users, the maintainer can move the widget to the Usage and Cost Analytics API (beta), where each product keeps its own key type.